**As a sanity check, I want my `1d` rows from Claude usage analytics to add up to an unbucketed total. How should I choose start and end times?**

Put both ends on UTC midnight. The beta Usage and Cost Analytics API rounds `starting_at` and `ending_at` down before it computes anything. With a `time_bucket_width`, each end drops to a UTC bucket boundary, and with no width, each end drops to the hour.

Suppose you pass 09:30 UTC as the start. The `1d` read begins at 00:00 UTC that day, while the unbucketed read begins at 09:00, so identical timestamps cover different periods and the sums aren't comparable. The end shifts in the same way.

The general rule is to pick boundaries that neither read will move, and UTC midnight satisfies that whenever one read uses `1d`.